**A curator who doesn't want a terminal**

The audio-guide app for a natural history museum is built by one developer, and the curator keeps emailing him to try new agent ideas on her behalf. She has no interest in installing tools or learning commands.

The museum's self-hosted Claude Managed Agents server already has what she needs. Its console is a webpage, served at the same address as the server's API, that requires no code, SDK, or CLI. People use it to create agents, run sessions, and manage environments, credential vaults, memory stores, and skills. Once an administrator has set up sign-in, the curator opens the page, clicks **Continue with SSO**, and creates her own agents, with her role deciding what she sees. The developer loses nothing: his code, or the `ant` CLI, can do the same work by calling the server's API.